**If someone breaks our customer-owned bucket at noon, does Anthropic's storage webhook fire right then?**

Don't count on it. Only Anthropic's daily check starts these events. `external_storage.failed` is sent when a bucket fails that check, and `external_storage.recovered` when it passes again afterward. Since the check runs once a day, an event can arrive a day or more after the change, and there's no test event to trigger one on demand.

Receiving them requires organization webhooks, a beta feature of the Claude API. The first matching case applies: an organization with HIPAA readiness enabled can't use them, one that can use customer-managed encryption keys has them, and any other, including one with only customer-owned storage, requests access from its Anthropic account team.